# How to prepare a Mac or Windows machine for Claude Code deep links

Teams put `claude-cli://` deep links in runbooks and alerts so that a click opens Claude Code in a terminal, in the right repository, with a prompt pre-filled. These steps prevent the three common failures: nothing opens, the wrong directory opens, or the wrong terminal opens.

1. **Settle the terminal.** On macOS, do the following steps in the terminal you want links to use, because starting `claude` in a terminal makes the next deep link use it. On Windows the order of terminals is fixed, so install Windows Terminal if you want links to open there instead of in a PowerShell or `cmd.exe` window.

2. **Run `claude` inside each clone that links refer to.** A link's `repo` parameter resolves only to clones that Claude Code has already seen, and running `claude` in the clone once records its path. Without this step the session opens in your home directory. A link can also avoid the lookup by using `cwd` with an absolute path.

3. **Send a prompt before exiting.** In an interactive session, Claude Code registers the `claude-cli://` handler with the operating system when you send something. Starting a session and sending nothing leaves the handler unregistered, which is the likely reason when a click does nothing.

4. **Exit and test a link**, replacing `acme/payments` with your repository slug.

On macOS:

```bash
open "claude-cli://open?repo=acme/payments&q=review%20open%20PRs"
```

In PowerShell on Windows:

```powershell
Start-Process "claude-cli://open?repo=acme/payments&q=review%20open%20PRs"
```

A new terminal window should open with Claude Code running and the prompt waiting in the input box.